Tomás has inherited a fitness studio's web app in which members join live classes, and some joins are timing out. A colleague asks which flavor of the embedded meeting the app runs. Tomás did not write the code and does not know how to tell.

The timeout reference for the Zoom Meeting SDK on the web, part of the Zoom plugin for Claude in Anthropic's knowledge-work-plugins repository, distinguishes two views. Client View is the CDN option and is identified by `ZoomMtg`. Component View is the npm option and is identified by `ZoomMtgEmbedded`.

The distinction matters here because the reference puts Client View versus Component View among its quick questions for a join timeout or browser restriction error. Tomás can search the codebase for the two names: `ZoomMtgEmbedded` points to Component View, and plain `ZoomMtg` points to Client View.